Understanding how a React Native app embeds a Zoom meeting means keeping three pieces apart: the iOS/Android SDK layers, the native bridge, and the JS wrapper, which is the `@zoom/meetingsdk-react-native` package. That breakdown is how the skill `zoom-meeting-sdk-react-native` describes the architecture of the Zoom Meeting SDK for React Native. The skill ships in the partner-built Zoom plugin for Claude, published in Anthropic's GitHub repository anthropics/knowledge-work-plugins.